**Do custom tools in Claude Managed Agents need a `default_config` block for permissions, like the built-in toolset? I assumed they shared a layout.**

They are laid out differently. `default_config` is where the built-in `agent_toolset_20260401` toolset keeps its policy. A custom tool, meaning one you define yourself, carries `permission_policy` directly on its own entry, next to `type`, `name`, `description` and `input_schema`. In the Python SDK, the entry belongs in the `tools` list passed to `client.beta.agents.create`:

```python
{
    "type": "custom",
    "name": "run_tests",
    "description": "Run the test suite",
    "input_schema": {
        "type": "object",
        "properties": {
            "test_path": {"type": "string", "description": "Path to test file"}
        },
        "required": ["test_path"],
    },
    "permission_policy": {"type": "auto"},
}
```

Here `input_schema` describes an object with one required string property, `test_path`, and the policy is `auto`.